An office manager named Hélène has a thread with Claude in a public Slack channel about laptop orders, and she wants the IT team to take over in their channel. She is about to type the channel's name from memory as plain text.

For the `!fork` command in Claude Tag (Claude in Slack), the destination needs to arrive as a channel mention. Hélène types `#`, waits for Slack's autocomplete list, and selects the channel from it:

```text
@Claude !fork #it-requests turn this into a purchase checklist
```

Before sending, she confirms three things about `#it-requests`. It has to be a public channel, she has to be a member, and Claude has to be a member too. If Claude is missing, `/invite @Claude` in that channel adds it. With those conditions met, Claude continues the laptop conversation in a new thread there.